As the store-facing half of Claude for commerce, an open-source blueprint for commerce agents on Claude, the merchant agent works for whoever runs the store. Those users may be a business's internal operations staff or the sellers on its platform. The agent connects to five kinds of systems through a backend interface of its own: analytics, catalog, inventory, pricing, and campaigns.